**Q: How do I get to my company's learning report in Claude Academy? I'm an admin but I'm not seeing our organization's data.**

The feature is called Org reports. To open it:

1. Sign in to Claude Academy using your work Claude account.
2. Click your avatar at the top right.
3. Pick Org reports.
4. If claude.ai prompts you to approve access to reports, approve the request.

When an admin still can't see the report, Academy may be linked to a personal account or to a different organization. Academy connects to whichever account was active at claude.ai when you authorized it. To switch, sign out of claude.ai, sign in again with the right account, and re-authorize Academy.